**Can my agent script live in the same container as the browser? One image is simpler. (Claude SDK browser toolset)**

Keep them apart. The code that calls the Claude API holds your API key and the conversation, so it belongs outside the browser's container.

This split affects how you configure the beta browser toolset in the Python and TypeScript SDKs. The toolset executes in the process of your API-calling code, whether you use the tool runner (the SDK's agentic loop) or call `tool_result` (`toolResult` in TypeScript). The browser therefore has a different filesystem from the toolset. Treat it as a remote browser and follow the precautions for remote browsers, such as leaving `file_upload` off unless the driver checks upload paths where the browser runs.